**I've been listing a session thread's events on Amazon Bedrock through the path that ends in `/events`. If I want a stream instead, I assume there's a separate endpoint with a different last segment. Is that right?**

Yes, streaming has its own endpoint. The Claude API's beta reference for Amazon Bedrock calls it Stream Session Thread Events, and it streams the events of a session thread:

```
GET /anthropic/v1/sessions/{session_id}/threads/{thread_id}/stream
```

Like the list endpoint, it uses GET and takes `session_id` and `thread_id` in the path, but the final segment is `/stream` in place of `/events`. In the stream, a built-in tool call's result can be a `user.tool_result` event or an `agent.tool_result` event, so handle both.